Every Google service account is identified in two ways within a full-format Google identity token: by an address that people can read and by an opaque number. For Workload Identity Federation to the Claude API, the Anthropic federation rule should check both rather than pick one. Google never reuses the number, so pinning it protects the rule if the account is deleted and a new one is later created under the same address. The number arrives in the `sub` claim, and the address arrives in the `email` claim.